**Surely the service-accounts accessor is spelled identically in every Anthropic SDK? I was about to find-and-replace across our repos.**

Hold off, because the spelling varies by language. For Claude Platform's Workload Identity Federation (WIF), service accounts are the non-human identities that federated tokens act as, and their Admin API accessor comes in three casings:

- Python and Rust use snake_case: `client.organization.service_accounts` and `client.organization().service_accounts()`.
- TypeScript, Java, and PHP use camelCase: `client.organization.serviceAccounts`, `client.organization().serviceAccounts()`, and `$client->organization->serviceAccounts`.
- C# and Go use PascalCase, and both write `client.Organization.ServiceAccounts`.

Casing isn't the only difference. Rust and Java reach the resource through method calls with parentheses, and PHP uses `->`. Every language needs an `org:admin` OAuth token for these endpoints.